A developer who wants a Python Agent SDK agent to skip the majority of permission checks on tool execution can do so with one mode, and should apply it cautiously. The word "majority" matters here: certain controls stay in force even in this mode, so an application cannot assume that every check is gone. The mode is `"bypassPermissions"`, one of the six `PermissionMode` strings, and it is set on `ClaudeAgentOptions`:

```python
from claude_agent_sdk import ClaudeAgentOptions

options = ClaudeAgentOptions(permission_mode="bypassPermissions")
```